A junior associate has been told that the overnight sector research finished. He needs to find the document, and his portfolio manager has asked whether it could come as slides next time.

In the `market-researcher` managed-agent template in Anthropic's GitHub repository anthropics/financial-services, the deliverable comes from the `note-writer` worker. It produces a `.docx` file in the `out` directory, with the sector in the file name:

```
./out/primer-<sector>.docx
```

`note-writer` also produces a `.pptx` file, but only if slides are requested. The associate should therefore look for the `.docx` today and make sure slides are asked for on the next run.

The files come from `note-writer` because it is the template's Write-holder, the tier with the `Read`, `Write` and `Edit` tools. It has no connectors and does not touch untrusted documents such as third-party reports.